`client.Beta.Messages.ToolRunner` builds the beta tool runner in Claude's C# SDK from two arguments: a `MessageCreateParams` object and a list of tools. Calling `Streaming()` on the result returns a nested async sequence containing one inner stream for each API call. Consume it with two `await foreach` loops, the outer for streams and the inner for events.

```csharp
var client = new AnthropicClient();
var runner = client.Beta.Messages.ToolRunner(
    new MessageCreateParams
    {
        Model = Model.ClaudeOpus5_6,
        MaxTokens = 1024,
        Messages = [new BetaUserMessageParam { Content = "Add 64 and 19." }],
    },
    [calculateSumTool]
);

await foreach (var stream in runner.Streaming())
{
    await foreach (var streamEvent in stream)
    {
        // handle streamEvent
    }
}
```